A freelance web developer is building an automated publishing pipeline for a bakery chain whose site runs on Contentful. At first she wants the AI only to look things up, and later to make changes. An all-or-nothing switch would not suit her.

Granular Tool Control, a feature of the Contentful Remote MCP App, works at the level of the single tool. The Contentful MCP listing in the Claude marketplace says individual tools can be toggled on or off. That allows two arrangements the listing names: restricting AI clients to read-only content queries, or enabling write operations for agentic content pipelines.

She can begin with tools such as create_entry and delete_entry switched off, and have them turned on one at a time when the pipeline is ready to write.